`down`, aimed at the new project, is the recovery command in a no-gap change to a Claude Enterprise MCP tunnel on Docker Compose, where a second Compose project named in `NEW` starts beside the first:

```bash
docker compose -p "${NEW:?}" down
```

It removes the new project. Use it after a failed check at any of three points: starting the new proxy, starting the new tunnel client, or testing with tool calls. Run it ahead of another attempt, and undo or correct the edit immediately.